**Q: Our Claude Managed Agents agent has an effort level configured. If I swap the model for one session, that setting comes along, right?**

It doesn't. A `model` override in `agent_with_overrides`, the per-session override form of the `agent` parameter, replaces the agent's entire `model` object. The `effort` setting lives inside that object, so the agent's level is dropped with it. An override that has no `effort` runs at the default effort level of the model it names.

To control the level, supply `model` as an object and set `effort` inside it. Check that the chosen model supports that level, because an unsupported one returns a 400 error. If you don't override `model` at all, the session inherits the agent's model object, including its effort.